**When raising the token limit does not fix Claude's JSON**

A retry with a larger `max_tokens` or `max_completion_tokens` is the first remedy when Claude, called through the OpenAI SDK compatibility layer with `response_format`, returns JSON that is partial or absent. The faulty output is thrown away. Should the retry end identically, further attempts should stop, and the prompt should be compared with the schema for differing keys and values. The signal in both cases is `finish_reason: "length"`, which models later than Claude 5.5 can also return when a response fails to match the schema.